`gateway.config.routes` is where the Helm `values.yaml` of a Claude Enterprise MCP tunnel maps names to internal server URLs, and the stack needs one entry at minimum. Names are limited to lowercase letters, digits, and hyphens. URLs follow the form `scheme://host:port` and carry no path. When the scheme is `https://`, the proxy settings must also include `include_system_cas` or a mounted `ca_file`.

```yaml
gateway:
  config:
    routes:
      docs: http://docs-mcp.example.corp:8080
```